Hundreds of hours saved through automated data collection was one of three headline outcomes reported for Clay, the AI-powered sales outreach platform, after it began using Claude. Better performance at producing copy and creative messaging was another, alongside a rise in the satisfaction and engagement of Clay's users. All three outcomes come from the customer case study that Anthropic published about Clay.